Pacific Community Ventures (PCV) compared AI providers while building AIKKA, its voice survey tool. The team ran the same voice transcripts through several providers and watched how each categorized, or "coded," the responses. Chief Data Officer Sachi Shenoy said that on nuance and coding accuracy, "Claude always won out." According to PCV's Claude case study, other providers averaged a mixed answer into "positive," while Claude held onto the contradictions. Shenoy gave "tepid positivity mixed with uncertainty" as the kind of label Claude would produce. PCV went on to run AIKKA on Claude Opus.